An endpoint path shows which kind of Zoom Team Chat integration is in play. Calls to `/v2/im/chat/messages` go with Client Credentials authentication and the Chatbot API, which together make a bot-type integration. Calls to `/v2/chat/users/...` go with User OAuth and the Team Chat API, the combination that makes a user-type integration. These pairings are set out in the API Selection Guide of the Zoom Plugin's team-chat skill.